A systems administrator maintains a build machine with a Docker engine older than version 23.0 and asks whether it can build the research-agent image from Anthropic's claude-cookbooks repository. It takes one extra setting. The build in `claude_agent_sdk/hosting/` uses a file next to the Dockerfile with a prefixed name, `Dockerfile.dockerignore`, and that file requires BuildKit. BuildKit is the default builder in Docker 23.0+ and Docker Desktop, so those need nothing more. On an older engine like hers, the build should be run with `DOCKER_BUILDKIT=1`:

```bash
cd claude_agent_sdk/
DOCKER_BUILDKIT=1 docker build -f hosting/Dockerfile -t research-agent .
```

A colleague on Docker Desktop or Docker 23.0+ runs the same `docker build` command without the variable.